Idle timeouts in a streaming client need raising if they are short and the request uses structured outputs or strict tool use on Claude Opus 5.6. The output comes in larger pieces, and as much as 30 seconds can pass from one event to the next. The client should also drop unfinished tool calls, meaning those without a `content_block_stop` event. They are neither executed nor sent back to the API, and the stream that carried them can close with an `error` event.